`ant auth login --profile <name>` leaves the named profile active in the Claude API's `ant` CLI, so a privileged login needs cleanup. Run `ant profile list` beforehand and note the profile marked `*`. Afterwards activate it again, or activate another listed profile if none was marked or the privileged one was. The last command below removes every profile and credential, and is only for when no other profile exists.

```sh
ant profile list
ant profile activate <profile>
env -u ANTHROPIC_BASE_URL ant auth logout --all   # only if there is no other profile
```